Some of a vendor's customers will hold Anthropic's approval for zero data retention (ZDR) while others are waiting or never applied, and Claude Platform keeps the groups apart with a pair of workspaces. One has ZDR; the other has 30-day retention. A customer Anthropic hasn't approved yet has all of its requests to models under the Platform Zero Data Retention terms routed through the second. On this end-customer application path, the customers who belong in the ZDR workspace are called "eligible," a label that Anthropic's approval confers.